**Q: `.asResponse()` works on `client.messages.create()`, but I can't call it on `client.messages.stream()` or the beta tool runner. How do I see headers there? (Anthropic TypeScript SDK)**

`.asResponse()` is a method of `APIPromise`, the promise type that most SDK methods return. Helpers such as `client.messages.stream()` and `client.beta.messages.toolRunner()` don't return an `APIPromise`, so `.asResponse()` isn't available on them.

The way to reach response headers differs between the two helpers:

- For `client.messages.stream()`, call `.withResponse()` on the stream that the helper returns.
- For `client.beta.messages.toolRunner()`, use SDK middleware.

The stream's `.withResponse()` doesn't carry over to the tool runner, so pick the approach that matches the helper you are calling.